**Q: Marketing wants the assistant to carry our name and sound like us. Is the persona in Claude for commerce fixed?**

It isn't fixed. Claude for commerce is an open-source reference implementation of shopping and merchant agents that you fork and adapt, and branding is one of the steps in adapting it by hand. You set three things: the brand name, the assistant name, and the voice. That step sits alongside the other manual work, which is implementing the shopping or merchant backend interface over your services and using the configuration flags to switch off systems you don't have. Ask your marketing team for those three items so they are ready when you configure your fork.